Dynamic workflows, a beta feature of Claude Managed Agents, lets an agent take on a task that is too large for one conversation. You describe the work, and the agent that the session runs writes a workflow for it. The workflow is a program that runs other agents, collects what each one returns, and combines the results. A review of hundreds of documents is an example of the kind of task this feature handles.